An IT administrator at a hospital network's software group has added several connectors, skills and plugins to Claude. Her manager asks which of them anyone touched on Monday, and for plugins, how many were installed as well as run.

The beta Organization analytics endpoints of the Claude API give one call per kind of extension:

```
GET /v1/organizations/analytics/connectors
GET /v1/organizations/analytics/skills
GET /v1/organizations/analytics/plugins
```

Get Connector Usage returns usage per connector for a given day, and Get Skill Usage returns usage per skill for a given day; both use cursor-based pagination. Get Plugin Usage reports per-plugin install and invocation usage for a given day, with pagination, so it answers the manager's question about installs alongside runs. The administrator requests Monday from each endpoint and pages through the results.